**We've used CRMs for years, and the real pain is stale deal data and dropped follow-ups. Am I right that the Bigin connector for Claude is supposed to help with that upkeep, and not only with contact records?**

That's correct. Among the things the Zoho Bigin connector can help with, its Claude marketplace listing includes "Updating sales records and keeping pipeline data current". It also lists tracking deal stages and sales activities, which covers where each deal stands in the pipeline. For the follow-up side, the listing for Bigin by Zoho CRM names managing tasks, notes and follow-ups. These sit alongside its help with contacts, companies and customer records.